The agent in Claude Desktop on 3P, which is the Claude Code engine that runs sessions, can connect directly even when a proxy was named for the inference endpoint. This happens when the OS or PAC (proxy auto-configuration) answer for that endpoint allowed `DIRECT` beside a proxy, and the proxy accepted no connection at the moment a local Code session started. The app itself can remain proxied while the agent goes direct.